**`permissions.deny`, `sandbox.filesystem.denyWrite` and `sandbox.credentials`**

In the Claude Code HIPAA settings example (anthropics/claude-code on GitHub), three places are meant to be extended before deployment: the `Read` and `Edit` rules in `permissions.deny`, then `sandbox.filesystem.denyWrite`, and `sandbox.credentials`. The additions are the other shells, `PATH` directories and secrets on the organization's computers. Every credential path that is added also needs an `Edit` rule, because `denyWrite` binds sandboxed commands and not Claude's own file edits.